The countdown used by task budgets, a beta Claude API feature that gives Claude an advisory token allowance, reflects the tokens the model has processed in the current agentic loop. Tokens that a client resends between requests are not what it measures. As a result, a client that sends the full conversation history with every follow-up request might arrive at a token count that differs from the budget Claude is tracking.